**Error code troubleshooting in the Zoom plugin's cobrowse-sdk skill**

The Zoom plugin is a partner-built Claude plugin kept in the `partner-built/zoom-plugin` directory of Anthropic's GitHub repository anthropics/knowledge-work-plugins. Its README describes it as a plugin for planning, building, and debugging Zoom integrations. According to that README, it helps choose the right Zoom surface, shape implementations, debug failures, and route into the right Zoom references without making the user read the whole doc tree first.

One of the plugin's skills, stored under its `skills/` folder, is named `cobrowse-sdk` and concerns Zoom's Cobrowse SDK. That skill has a troubleshooting folder, and in it sits a short page titled "Error Codes Troubleshooting", at this path:

```
partner-built/zoom-plugin/skills/cobrowse-sdk/troubleshooting/error-codes.md
```

The page gives Claude a single instruction: "Use official API guidance and startup diagnostics to map error behavior." Two kinds of evidence are named in that sentence. The first is the official guidance for the API, and the second is the diagnostics from startup. Claude is told to draw on both when working out how a Cobrowse SDK error behaves.

No individual error codes are listed on the troubleshooting page. Under the word "See:" it points to two other documents, one labelled "Error Codes Reference" and the other labelled "API (official)". The page therefore works as a pointer, which fits the routing role that the README describes for the plugin as a whole: it states a method in one line and sends the reader on to the reference material.